**`OfAssistant` in a Go `MessageParam` literal (Claude API SDK v2)**

`OfAssistant` is the field of the `anthropic.MessageParam` union that holds an `*AssistantMessageParam` in v2 of the Go SDK (API version `2026-10-21`). `OfUser` holds a `*UserMessageParam`, and `OfSystem` a `*SystemMessageParam`.

```go
anthropic.MessageParam{OfAssistant: &anthropic.AssistantMessageParam{
	Content: blocks,
}}
```

No `Role` appears in the literal, since every role's type marshals its own role. The resulting JSON is what v1 sent; the one difference is the order of keys in a beta system message.